**The value `2026-10-21` in external key validation requests**

The string `2026-10-21` appears in the example requests that validate an external key config against a customer's KMS (key management service) through the Claude API. It is sent as the value of a request header that the Validate External Key endpoint (`POST /v1/organizations/external_keys/{external_key_id}/validate`) treats as optional rather than required. That header is `anthropic-version`, and its type is string.

```
anthropic-version: 2026-10-21
```